Reddit MCP Buddy, a Claude marketplace plugin for browsing Reddit in Claude Desktop, requires no API keys according to its listing. The listing says that the plugin "Works instantly in anonymous mode" and that it comes with "zero configuration required." On the listing's account, a user does not have to obtain a key or adjust settings before starting.